**Getting an accurate count of a OneDrive or SharePoint folder**

To learn how many files a OneDrive or SharePoint folder holds, a member can word the request like this: "Open the folder and list every file as a numbered list. Don't use search results." A count drawn from a search may take in files stored elsewhere, and an estimate may be off. This wording is the remedy for wrong folder totals in Claude Desktop with the Claude for Government Microsoft 365 connector.